A university's backup job re-reads its entire claude.ai chat list each night, because the developer found no reliable way to remember where the last run stopped.

The Compliance API's List chats endpoint (`GET /v1/compliance/apps/chats`, Claude Enterprise only) provides that bookmark. Results sort ascending, oldest first, by the `order_by` field, which defaults to `created_at`, and ties are broken by `id`. Each response includes the cursor fields `first_id`, `last_id`, and `has_more`. A cursor is a value marking a position in the list.

Within a run, the job passes the response's `last_id` as `after_id` on the next request, moving toward newer chats while `has_more` is true. Across runs, it persists the final page's `last_id` and resumes from it as `after_id`. With the organization-wide list under `order_by=updated_at`, each resumed run returns brand-new chats along with older ones that gained messages, entered or left a project, or were deleted in claude.ai.